A food bank's agent must read donation offers from strangers and grocers' webpages, then update pickup schedules. Removing either half would defeat its purpose.

Claude Managed Agents (beta) recommends one of three designs when an agent reads untrusted input and also acts:

- **One narrow custom tool.** The food bank's application runs it, checks its input and holds the credential.
- **A person's approval.** Setting `always_ask` on the powerful tool means someone approves each call.
- **Splitting reading from acting.** In one multiagent session, a lead agent gives tasks to a fetcher, which reads the web, and a writer, which changes files or records.

The split has a limit. The three agents share the sandbox, its files and the vault credentials, so it separates only tools and conversations. The lead can pass fetched text to the writer, whose tools should stay on `auto` or `always_ask`.